Tomás, a contractor automating offboarding for a fintech startup, has a spreadsheet listing retired identity providers by friendly name and web address. He wonders which column to feed into the Claude API call that retires them. Neither one fits. The beta Archive Federation Issuer endpoint identifies its target by a single path parameter, `federation_issuer_id`, a string holding the ID of the federation issuer (the registered external OIDC identity provider) to archive. Such IDs look like `fdis_01SDCCSbTxrXDpWc1phhtcfK`, so a filled-in request line reads:

```
POST /v1/organizations/federation_issuers/fdis_01SDCCSbTxrXDpWc1phhtcfK/archive
```

Tomás adds an ID column to his sheet and builds the URL from it. The request needs an OAuth access token with the `org:admin` scope, and it fails with HTTP 400 if a non-archived federation rule still references that issuer.